**The `renames` map in a Claude Code marketplace**

`renames` is a top-level map in `marketplace.json` that migrates existing users when a plugin's `name` must change or an entry is removed from `plugins`. Each former name maps to its current name, or to `null` when the plugin is gone. With the map in place, Claude Code migrates users instead of reporting `Plugin "<name>" not found in marketplace`.

```json
"renames": {
  "formatter": "code-formatter",
  "legacy-linter": null
}
```